# Choosing an MCP Server Type for a Claude Code Plugin

The plugin-dev toolkit's mcp-integration skill describes four kinds of Model Context Protocol (MCP) server that a Claude Code plugin can use: stdio, SSE, HTTP and WebSocket. Its stdio examples have `command`, `args` and `env` and no `type` field, whereas the other three each pair a `type` with a `url`. These questions map the skill's use cases to a type.

**Does the server run on the local machine?** Choose stdio, which the skill calls best for local tools and custom servers. File system access, local database connections and NPM-packaged MCP servers are among its use cases. Claude Code spawns the server as a child process, manages it and talks to it over stdin/stdout, and the process terminates when Claude Code exits.

**Is it a hosted cloud service with OAuth?** Choose SSE (Server-Sent Events), set with `"type": "sse"`. Nothing is installed locally. Official hosted servers such as Asana and GitHub are listed here. OAuth flows are automatic, the user is prompted on first use, and Claude Code manages the tokens.

**Is it a REST API that authenticates with a token?** Choose HTTP, set with `"type": "http"`, a `url` and `headers` such as `"Authorization": "Bearer ${API_TOKEN}"`, with custom headers added where needed. Custom API backends and stateless interactions also belong to this type.

**Does it need real-time traffic in both directions?** Choose WebSocket, set with `"type": "ws"`, a `url` (a `wss://` address in the skill's example) and `headers` such as `"Authorization": "Bearer ${TOKEN}"`. Its use cases are real-time data streaming, persistent connections, push notifications from the server and low-latency requirements.